# Pull request description: remove forced `tool_choice` from the recipe assistant

## Why

The Claude model that we are moving to is one of those that don't support forced tool use. Forced tool use means telling Claude through `tool_choice` that it must call some tool (`{"type": "any"}`) or one named tool (`{"type": "tool", "name": "..."}`). Both forms now come back from the Claude API as a 400 `invalid_request_error`:

```text
tool_choice: type "tool" and "any" are not supported for this model.
```

Only `auto`, which is the default, and `none` are accepted. The token counting endpoint enforces the same rule, so our counting helper is updated as well.

## What changed

We forced calls in three places for three different reasons, so each gets its own replacement. All of them run with:

```json
{"tool_choice": {"type": "auto"}}
```

1. **Pantry lookup.** We needed Claude to call this tool before suggesting a meal. The `user` message now asks for it ("Check my pantry with the lookup tool first"), and the handler verifies that the call happened, since `auto` doesn't compel it.
2. **Shopping list writer.** The concern was malformed arguments. Strict tool use is now turned on for it, which keeps the tool's inputs valid against its schema.
3. **Recipe formatter.** This was never a real tool. We forced it only to receive the answer as JSON in a fixed shape. It is deleted, and structured outputs now define the format of the response itself.

## For reviewers

Please confirm that no code path still sets `any` or `tool`, including the token counting path, and that the pantry check handles a reply in which Claude made no call.